A developer at a hotel group is assembling a test environment for the Compliance API, which retrieves organization activity and content. Signed in as primary owner of a Claude Enterprise organization, she opens the Organization and access page under **Organization settings** in claude.ai to link a Claude Console organization. The option she expected is missing.

She is looking for **Merge organizations**, which links two organizations under a shared parent. It appears only when her organization has both a parent organization and a verified domain. It is hidden if the organization is a hybrid deployment, or if its parent organization is enrolled in Centralized Management.

She should check those four conditions in turn. If the domain is unverified, she completes the **Verify your domain(s)** step from the single sign-on (SSO) setup guide in Claude's support center, then returns to the page.